# Self-test: Enterprise Frontier Safeguards basics

These questions concern Enterprise Frontier Safeguards (EFS), a beta offering from Anthropic that provides Zero Data Retention (ZDR) to eligible organizations.

## Questions

1. The Programs page in the Claude Console has no **Enterprise Frontier Safeguards** entry. What comes next?
2. Who accepts the EFS terms, and when?
3. Where do customers on Amazon Bedrock and on Claude Models on Google Cloud (Google managed) turn for access?
4. What chiefly distinguishes EFS from Enterprise Data Controls?
5. Which extra controls remain available with Enterprise Data Controls on Claude Platform?
6. Under what condition would Anthropic train Claude models on enterprise data?

## Answers

1. The organization applies for EFS.
2. An Organization Admin accepts them from the Programs page, once Anthropic has confirmed that the organization is eligible. Setup then follows the EFS setup guide for the platform in use.
3. Amazon Bedrock customers go through AWS. Customers of the Google managed offering go through their Anthropic account team.
4. The storage location of Sealed Safety Data is the main difference. EFS writes it to storage that the customer owns, which makes EFS ZDR. Under Enterprise Data Controls, the workspace remains on Anthropic-managed storage.
5. The organization can use a customer-managed key and can turn off Anthropic Human Review.
6. Explicit permission is the condition. Without it, Anthropic does not train Claude models on enterprise data.